A topic list and a set of filters moved into a team's permanent research tool just one day after they appeared in a temporary piece of work. They came from an artifact (something made by Claude) that a user researcher had built for exploring free-text survey answers. Although it started as a snapshot, those two parts proved worth keeping. Kevin Martin reported the case on December 16, 2026 in "How the Claude Code team uses Artifacts," where it illustrates reusing parts of an ephemeral artifact, one that is useful for a short time and not maintained.